**The price of one more point: marginal cost on a coding workload**

Total cost per attempt hides what each upgrade costs. Dividing a step's added dollars by its added percentage points shows it. The inputs below come from Anthropic's internal agentic-coding benchmark, 370 repository tasks graded by the repositories' own tests, with costs in USD per attempt. Effort is the level you choose for each request on Claude Platform to trade cost for intelligence.

```python
steps = [
    ("Opus 5.5 low -> medium",    74.8, 0.35, 86.6, 0.84),
    ("Opus 5.5 medium -> high",   86.6, 0.84, 88.4, 1.38),
    ("Opus 5.5 high -> xhigh",    88.4, 1.38, 91.1, 4.11),
    ("Opus 5.5 medium -> pairing", 86.6, 0.84, 90.1, 2.92),
]
for name, s0, c0, s1, c1 in steps:
    print(name, round((c1 - c0) / (s1 - s0), 2))
# 0.04, 0.3, 1.01, 0.59
```

Claude Opus 5.5's first step, to its default `medium`, bought 11.8 points at about four cents each. The next two steps cost roughly $0.30 and $1.01 per point.

The last row is a pairing: Claude Opus 5.5 at `high` does the task and consults Claude Fable 5.1 as an advisor. It gained 3.5 points over `medium` for about 3.5 times the money, measured September 19 to 20, 2026, with five attempts per task and 1,845 scored.

At the top of the range, Claude Fable 5.2 alone at `high` scored 93.5% for $5.39, the benchmark's best result, against 91.1% for $4.11 from Claude Opus 5.5 at `xhigh`. Each had one attempt per task, as did Claude Opus 5.5 at `low`.

Starting points differ by model. Claude Opus 5.5 defaults to `medium`, Claude Sonnet 5.5 and Claude Fable 5.1 to `high`, and Claude Fable 5.2 to `high` on the Messages API.